**Reacting to the way a run ends**

How execution ends decides which Claude Agent SDK hook callback runs. Saving session state before exit, when agent execution stops, is a job for `Stop`, which both the Python and TypeScript SDKs have. If an API error ends the turn in place of a normal stop, a failure log or an alert belongs in `StopFailure`. If an interrupt ends the turn of the main conversation, its source and reason can be recorded through `Interrupt`. Those last two events exist only in TypeScript.